**Q: `ant apply` returns 409 on the environment in the claude-quickstarts Slack bridge. Can it just take over the existing one?**

No, `ant apply` can't adopt an existing resource. Managed Agents environment names are unique per workspace, and `quickstart-slack-assistant-env` already exists there, usually from an earlier run of the quickstart's old `agents/setup.sh`. The environment is created first, so the agent wasn't created either.

You have two options:

1. Change `name` in `environments/slack-assistant.yaml` and run `ant apply agents environments` again.
2. To reuse the existing environment, delete `environments/slack-assistant.yaml`, set its ID as `CLAUDE_ENVIRONMENT_ID` in `.env`, and run `ant apply agents`.